**Q: Windows user here. Claude Code worked this morning, I updated it, and now I get `'claude' is not recognized`. Everyone says to fix PATH. Is that right?**

Timing changes the answer. When `'claude' is not recognized` shows up right after an update on Windows, the fix is to restore `claude.exe` from its backup. The same applies to `Couldn't start C:\Users\you\.local\bin\claude.exe` directly after an update. If that `Couldn't start` message appears at any other time, follow the fix written in the message itself.

A different signal comes from this lookup command:

```powershell
where.exe claude
```

If it prints `INFO: Could not find files for the given pattern(s).`, your next step is to check whether Claude Code is installed at all.